**The two parts of SKILL.md**

SKILL.md is the required file of every skill, and the skill-creator skill in Anthropic's financial-services repository describes it as having two required parts. The first is YAML frontmatter, which must contain the `name` and `description` fields. The second is a Markdown body with instructions and guidance for using the skill. The body is loaded only after the skill triggers, and it may not be loaded at all.

```
├── SKILL.md (required)
│   ├── YAML frontmatter metadata (required)
│   │   ├── name: (required)
│   │   └── description: (required)
│   └── Markdown instructions (required)
```